**Q: I'm new to the Claude Compliance API. When somebody changes an organization setting, what does that look like in the activity feed?**

Call `GET /v1/compliance/activities` and look in `data` for a `ClaudeOrganizationSettingsUpdated` activity. Its `updates` array holds change objects, each describing one setting. The `type` tells you which setting it is, `previous_value` is the value immediately before the change, and `current_value` is the value immediately after. Both value fields are optional and can be null, so your parser should handle a missing or null value.

One entry in `updates` could look like this:

```json
{
  "type": "voice_mode_enabled",
  "previous_value": false,
  "current_value": true
}
```

The activity itself also has the optional fields `id`, `attestations`, `created_at`, `organization_id` and `organization_uuid`. The two organization fields can be null.